**A small side task that shouldn't think hard**

Mei wrote a Claude Code mod that produces a one-line label for the current work through `$.model.fork`, the call her mod uses for side jobs. She keeps her own session at a high effort level for difficult refactoring, and she doesn't want a trivial label treated with the same care.

The `effort` option on `$.model.fork` solves this. Claude Code 2.1.318 (November 4, 2026) added it so that a quick side job can run at `low` whatever effort the session uses. Mei sets `effort` to `low` on the fork and leaves her session's level alone.

She can also check what happened, because the fork's result reports the effort that was sent. Reading that value in her mod confirms that the label job went out at `low`. The option requires version 2.1.318 or later, which `claude --version` shows.